**Decision guide: What Deepgram's case shows about formalizing Claude access**

An engineering leader who is weighing company-wide Claude access can test the decision against Deepgram, the speech-model startup profiled in an Anthropic case study. The claims below are Deepgram's experience and its leaders' views.

**Are engineers already working around limits?** At Deepgram, adoption ran ahead of any official plan, and engineers went from personal API keys to Claude Max subscriptions that they paid for themselves. Kris Efland, VP of Engineering, judged the cost plainly: "If your best people are paying out of pocket to get around your limits, you've already lost more than the license would've cost."

**Is the organization willing to change its own tooling?** Deepgram was. It open-sourced a terminal API that lets agents drive terminal I/O directly, fitting its tools to the agent and not the other way round. Efland called Claude "the only frontier model where the surrounding system is good enough that we've reshaped our own infrastructure around it," and he located the differentiator in the ecosystem of Claude Code, Cowork, MCP (the Model Context Protocol), skills and subagents. Deepgram also replaced roughly 80% of its legacy research stack with a new agent-native environment.

**What gains did Deepgram report, and at what level?** The answer depends on the unit measured. Deepgram documented 3–5x gains on team projects, and individuals reported more than 2x on routine work. Its most productive engineering team ran roughly 95% Claude-written code, a figure for that team alone.